Fix now, schedule or dismiss: those are the choices a service owner or on-call engineer has for each finding Claude raises after a monitored metric breaches its band, with product-facing ones going to the product owner. A dismissal feeds back into tuning the bands, which cuts noise, and a shipped fix gains an eval for the incident to guard against repeats. Each finding arrives as intent.md in the Stage 1: Plan format, listing the anomaly with evidence, a proposed outcome, affected systems and open questions. The process is part of "closing the loop" in Anthropic's AI-native SDLC playbook.